**Q: Our director cares about morale as much as money. I believe the process-optimization skill in Anthropic's Operations plugin counts employee satisfaction when judging an improvement. Can you confirm?**

It does. "Measure Impact", the fourth and final step in the skill's analysis framework, lists four metrics, and employee satisfaction improvement is one of them. The other three are time saved per cycle, error rate reduction and cost savings. A proposed change to a process is therefore assessed for speed, errors, cost and its effect on staff. The skill's required output also includes estimated impact, presented with a before/after comparison of the process, specific recommendations and an implementation plan.